**Office just closed on me while Claude for M365 was working on my file. How do I get my work back, and can I pick up where I left off?**

Reopen the file and look for the Document Recovery pane. If you were working in Excel, there is a second route: go to File, Info, Manage Document, Recover Unsaved Workbooks.

Once you have recovered your work, start a new chat in Claude for M365 and make the request smaller than the one that was running when Office closed. In a workbook, that can mean naming one sheet and range. In a presentation, it can mean changing only a few slides. If Office closes often, send your IT admin the chat transcript and the time of the problem.